**Q: We're a GKE and Cloud Run shop. Am I right that a customer has described Claude on Vertex AI as fitting in with those workloads?**

A: You are. Justin Watts, a Distinguished Engineer quoted on Anthropic's Claude on Google Cloud page, called having Claude on Vertex AI, the Google Cloud platform, "a win-win that makes life so much easier." Watts named two halves to that win. One is a model that, in Watts's words, "excels at tool calling." The other is a comprehensive platform that integrates with the company's core Google Cloud workloads, with GKE (Google Kubernetes Engine) and Cloud Run as the examples. Of that pairing, Watts said, "that's the magic."